Dispatch turns are a per-user daily metric in the Claude Enterprise Analytics API, which is available on the Enterprise plan only. They measure autonomous background work and are exclusive to Claude Cowork. The metric appears in per-user daily activity next to distinct sessions started, tool actions completed, messages sent, skill invocations, and connector invocations.